**An engineer moved out of one of our RBAC groups at midday. In group-filtered Claude activity summaries, does that day still count for the old group?**

It does. When you call the Claude API's Get Activity Summaries endpoint (`GET /v1/organizations/analytics/summaries`) with `filter[]=rbac_group_id:{id}`, a user matches for a given UTC day if they held the group at any point in that day. This is called time-of-usage attribution: membership is judged day by day, so don't read the results as a report on whoever belongs to the group now.

The filter applies to the entire day series, which is re-aggregated from the activity of individual members. The endpoint is available on the Claude Enterprise plan and needs an API key with the `read:analytics` scope.